A logistics company has decided to give its staff Claude, and the rollout has landed on Priya, the IT lead. Her checklist has three open questions: how to handle user identity, how to govern usage, and how to get employees ready to use Claude well. So far she has been piecing together answers from material written for individual users.

Claude Academy has resources meant for her role. Under the heading "For admins and IT," it offers admin guides for people rolling Claude out to an organization, and those guides cover identity, governance, and enablement, matching her three questions. Claude Academy also lists a tutorial called the "Claude Enterprise Administrator Guide," which runs 20 minutes. Priya can reach both from the Academy's page for Claude.